**pip's `--index-url` and private mirrors in the Chat sandbox**

`--index-url` is the pip option that names a private mirror when Claude installs packages in the advanced file analysis sandbox, the isolated VM used for code in Chat in Claude Desktop on third-party (3P). Naming the mirror is required because package managers otherwise contact their default index. The option alone isn't enough: the mirror's host must also be in `allowedEgressHosts`. A listed host can receive uploads from sandbox commands, which by default run without an approval prompt. Sandbox network access requires Claude Desktop 2.42304.0 or later.